Getting many distinct wordings out of one prompt calls for more randomness in a language model's predictions, and in fiction that extra randomness can change the answers as well as the phrasing. Getting cautious text that stays with the likeliest words and answers calls for less. One parameter serves both aims: temperature, set higher for the first and lower for the second. Lowering it makes output more deterministic without making it fully deterministic, so Claude API calls with the same input might still differ when the value is 0.